**Q: Python: how do I add one plugin to a Claude Tag Bundle? And remove one?**

Both use `update`, which takes the complete list. Read the current plugins of the Bundle (the object that gives Claude tools in Slack) immediately beforehand, then send that list with an ID appended to add a plugin, or omitted to remove one:

```python
import anthropic

client = anthropic.Anthropic()
bundle_id = "capp_011CZkZjLP1cWxj5EtMmdgbq"

current = client.beta.organization.claude_tag.bundles.plugins.retrieve(bundle_id)

result = client.beta.organization.claude_tag.bundles.plugins.update(
    bundle_id,
    plugin_ids=[*current.plugin_ids, "plugin_01Mr2wP7sU3aJ8vX5cY6nS9t"],
)

for plugin_id in result.plugin_ids:
    print(plugin_id)
```

The response carries the new list. Your Enterprise Admin API key needs `read:claude_tag` for the read and `write:claude_tag` for the change. The Claude Tag API is in beta and limited to Claude Enterprise organizations.